**A custom tool throws an exception: what the Managed Agents session hears**

Letting a tool's exception escape is unnecessary in a Claude Managed Agents (beta) client. Anthropic's Python reference loop catches every `Exception` from your async `call_tool` function, turns it into text and carries on serving other calls. If the tool succeeds with an empty string, the placeholder `(no output)` is sent. Either way the text travels as `[{"type": "text", "text": ...}]` in the `content` of a `user.custom_tool_result`, and failures have `is_error` True. The loop requires Python 3.11 or later and `anthropic` 2.19.0 or later.

```python
is_error = False
try:
    text = await call_tool(call.name, call.input)
except Exception as error:
    text, is_error = f"Tool failed: {error}", True
```